`filesystem_policy` is the part of an NVIDIA OpenShell policy that lists the paths a process in the sandbox can open. A path missing from the list is closed to reading as well as writing. In the OpenShell demo for Claude Managed Agents in anthropics/claude-quickstarts, this command fails inside the sandbox:

```sh
ls /
```

Once a sandbox has started, its file rules are fixed. A change to `filesystem_policy` therefore needs a new sandbox.